The two Google Cloud offerings follow different paths. Claude Models on Google Cloud (Anthropic managed) uses an application in Anthropic's Verification Portal, as do Claude Platform and Claude Platform on AWS. Claude Models on Google Cloud (Google managed) instead goes through the Anthropic account team, and a company without one contacts the Anthropic sales team. The AWS options differ too, since Amazon Bedrock customers get access from AWS. Together these make up the three routes to Enterprise Frontier Safeguards (EFS), which is in beta.